**Integration test fails on two OpenAI-branded headers**

*Our test suite asserts that `openai-version` and `openai-processing-ms` exist on each response. It passes against OpenAI and fails against Claude. I thought compatibility meant identical headers.*

Compatibility covers many of OpenAI's headers, but not these two. The Claude API's OpenAI SDK compatibility layer, which accepts requests from official OpenAI SDKs, returns neither `openai-version` nor `openai-processing-ms`. The failures reflect normal behavior rather than a misconfigured client, so skip those assertions when the base URL is `https://api.anthropic.com/v1/`.

Check the suite for `x-ratelimit-limit-requests` and `x-ratelimit-limit-tokens` too, since those are also not returned. Headers that are fully supported include `x-request-id`, `x-ratelimit-remaining-requests`, `x-ratelimit-remaining-tokens`, `x-ratelimit-reset-requests` and `x-ratelimit-reset-tokens`.